**Q: I wrote a long, rambling description on one of my agent's memory stores and now I'd like it gone entirely. How do I blank it out with the Claude API, and how long can a replacement be if I change my mind?**

Send an empty string. On the beta Update a Memory Store endpoint, `POST /v1/memory_stores/{memory_store_id}`, passing `""` as `description` clears it:

```json
{"description": ""}
```

If you later want new text, put it in the same field. The `description` body parameter is optional, is typed as string or null, and accepts a new description of up to 1,024 characters. The request fails with HTTP status 400 if the memory store is archived.